Claude's clarifying questions and its tool approval requests arrive through the same entry point in a TypeScript Claude Agent SDK application, so the code tells them apart by tool name. A name equal to `"AskUserQuestion"` marks a question for the user and is routed to the app's question handler, written by the developer. The place for this check is the `canUseTool` callback in the options of `query()`.

```typescript
options: {
  canUseTool: async (toolName, input) => {
    if (toolName === "AskUserQuestion") {
      return handleAskUserQuestion(input);
    }
    // Auto-approve other tools for this example
    return { behavior: "allow", updatedInput: input };
  }
}
```

Allowing all remaining tools unchanged is a shortcut meant for demonstration only.